During code review at a property management firm, someone questions a setup script that writes the company-wide access level onto every new plugin. The author argues it is harmless because the value matches what the marketplace already gives.

In the Plugins API (Claude Enterprise only; Enterprise Admin API key with `write:plugins`), that write has an effect. An organization-owned plugin without its own organization-wide installation setting inherits its marketplace's default. Setting the `organization` target stops the inheritance even when the two values are equal: `organization_installation_preference_inherited` becomes `false`, and later changes to the marketplace default no longer reach the plugin.

Plugins meant to follow the marketplace should not get this write. For those already written, removing the setting restores the default and leaves group settings unaffected:

```
DELETE /v1/organizations/plugins/{plugin_id}/installation_settings/organization
```

The flag then returns to `true`. The same request on a plugin that already inherits returns `404`.